To gate an agent's tool calls with a permission policy in Claude Managed Agents (beta) while running a Haiku, Sonnet or Opus model, check the model ID against the supported set. Two Haiku IDs qualify: `claude-haiku-4-5-20251001` and `claude-haiku-5-5`. Four Sonnet IDs do: `claude-sonnet-4-6`, `claude-sonnet-5`, `claude-sonnet-5-5` and `claude-sonnet-5-6`. Opus has seven, namely `claude-opus-4-5-20251101`, `claude-opus-4-6`, `claude-opus-4-7`, `claude-opus-4-8`, `claude-opus-5`, `claude-opus-5-5` and `claude-opus-5-6`.